Before a vendor meeting, a procurement analyst at a hotel group is asked for a quick sketch of the company on the other side of the table: how old it is, who runs it, how large it has grown, and which big brands already use it.

For Cresta, the customer experience company behind the Conductor agent builder, the profile published on claude.com on October 5, 2026 gives those basics. Cresta was founded in 2017, and its CEO was Ping Wu. It had raised $270M+ and reached $100M+ ARR (annual recurring revenue). The organizations it was helping with customer experience included United Airlines, CVS Health, and Marriott. The analyst should note the date beside the figures, because they describe Cresta as of that profile, and both dollar amounts are given as minimums.